**Q: Which identifiers should I dig up to get Foundry connected to our user profiles? My guess was the deployment name and an API key.**

Neither of those is what's asked for. With a Claude in Microsoft Foundry deployment hosted on Anthropic, your Anthropic account team arranges the link and needs two values from you:

1. The Azure tenant ID of your Foundry resource.
2. The ID of the organization that creates your user profiles, which is an organization on the Claude API.

The thing being linked is the organization that holds your Foundry resource. After sending both values, wait until the team confirms the link. Before that point, a request carrying the ID of a user profile from your Claude API organization returns a `400`. Afterward, the ID travels in the `anthropic-user-profile-id` header and attributes each request to an end customer.